**Terminal lab: four experiments with the local session list**

You need a Claude Enterprise organization and a Compliance Access Key with the `read:compliance_user_data` scope. Local sessions are Claude conversations run on users' machines.

**Experiment 1: list by date.** The `-G` flag with `--data-urlencode` sends the values as URL-encoded query parameters.

```bash
curl --fail-with-body -sS -G \
  "https://api.anthropic.com/v1/compliance/apps/sessions/local" \
  -H "x-api-key: $ANTHROPIC_COMPLIANCE_ACCESS_KEY" \
  -H "anthropic-version: 2026-10-21" \
  --data-urlencode "created_at.gte=2026-07-01T00:00:00Z" \
  --data-urlencode "limit=100"
```

**Experiment 2: inspect an entry.** Pick any object in `data`. Confirm that `type` is `compliance_local_session`, then find `id`, `organization_uuid`, `workspace_id`, `product_surface`, `created_at`, `updated_at`, a `user` object holding `id` and `email_address`, and a `tags` object. The tags may be `{}` or something like `{"cost_code": "CC-4410"}`. Look for entries where `workspace_id` or `user.email_address` is `null`; both are valid.

**Experiment 3: break the bounds.** Add this line to the first command:

```bash
  --data-urlencode "created_at.lt=2026-07-01T00:00:00Z" \
```

Expect 400 Bad Request, since the upper bound is not after the lower one. Change `created_at.lt` to `created_at.lte` and the request is accepted, because that pairing with `created_at.gte` is the only one allowing equal values. An upper bound in June would fail in either form.

**Experiment 4: reuse a stale cursor.** Save the `next_page` token from the first experiment and send it as `page` two days later. The API accepts it. However, it evaluates the cursor against the retention boundary as it stands now, so sessions whose oldest retained activity is about to age out can be skipped. Real walks should be completed within 24 hours of starting.